A backend developer has Claude post large JSON payloads to an in-house inventory API from Slack, and he wonders whether each payload makes a detour through Anthropic on its way there.

With Claude Tag's self-hosted Agent Proxy (public beta), which carries outbound traffic for sessions in a self-hosted environment, the check sent to Anthropic before forwarding doesn't include request or response bodies today. Bodies pass directly between the proxy and the host, in his case the inventory API.

Two exceptions apply. GitHub traffic the proxy relays goes to Anthropic with its body. And when the host is Anthropic's, the request reaches Anthropic or the provider that serves the site, body included; a third-party provider serves `code.claude.com/docs` and `claude.com/docs`, for example. What Claude reads and writes in the session also reaches Anthropic, such as in the session's transcript.